**Worked example: the eleventh session**

A developer is trying out self-hosted Claude Managed Agents on the development Docker Compose stack. In a few minutes she creates ten sessions and never sends them a message. She then creates an eleventh, stores its ID in `SESSION_ID`, connects with the `ant` CLI, and asks the agent to run `hostname`. The agent answers, but the tool call doesn't complete.

Her first suspicion is that no worker is polling the environment, so she reads `docker compose logs sandbox`. The workers are running, which points to capacity.

The stack starts 10 workers, and each runs a single session's sandbox container at a time. A session claims a free worker at creation, and one that never receives a message can hold it for as long as an hour. Her ten idle sessions occupy every worker, so the eleventh session's tool calls wait.

In the Compose terminal she prints the session ID behind each container:

```bash
docker ps --filter label=cma-server.sandbox --format '{{.Label "cma-server.session"}}'
```

Ten IDs appear. The eleventh is absent, because a waiting session has no container yet. In the `ant` terminal she presses Ctrl+C to leave the chat, archives each idle session by substituting its ID, and reconnects:

```bash
ant beta:sessions archive --session-id <session-id>
ant beta:sessions connect "$SESSION_ID"
```

Once a freed worker takes her session, the `hostname` call finishes.